A partner who juggles several clients wants to check, by opening one file, which engagement the plugin currently treats as the one he is working on. In the commercial-legal plugin from Anthropic's claude-for-legal repository, he looks at the practice-level CLAUDE.md, under the `## Matter workspaces` heading, for the `Active matter:` line. That line is the single source of truth for the active matter, and there is no separate state file. Running `/commercial-legal:matter-workspace switch <slug>` edits the line to name the chosen matter. Running `/commercial-legal:matter-workspace none` changes it to read:

```
Active matter: none — practice-level context only
```

With that value, no matter is active and work happens at practice level only.